**Sonnet is all we use. I'd guess the newest version has the widest platform reach for compaction that keeps recent turns?**

The newest one falls one platform short. For keep-tail compaction (older turns summarized, recent turns resent verbatim; Messages API beta `compact-2026-09-04`), Claude Sonnet 5.5 and Claude Sonnet 5 have the widest reach. Both are listed on the Claude API, Amazon Bedrock, Amazon Bedrock (bedrock-runtime), Claude Platform on AWS, Claude Models on Google Cloud (Google managed), and Microsoft Foundry hosted on Anthropic or on Azure.

Claude Sonnet 5.6 is on all of those lists except plain Amazon Bedrock, though bedrock-runtime does include it. Claude Sonnet 4.6 has two gaps: plain Amazon Bedrock and Microsoft Foundry (hosted on Azure).